September 28, 2026, brought a new Sonnet model to customers of Claude in Microsoft Foundry, Claude Models on Google Cloud (Google managed), Claude Platform on AWS, and Claude in Amazon Bedrock, as well as to the Claude API itself. All five platforms were part of the launch announcement. The model was Claude Sonnet 5.5, and its ID is `claude-sonnet-5-5`.